**Q: Does a tool marked `defer_loading` count in the preserved-thinking comparison on the Claude API?**

Not until something has named it. Preserved thinking, on models such as Claude Fable 5.1 and Claude Haiku 5.5, requires the system prompt, tools and earlier messages to match what produced each replayed thinking block. A `defer_loading` tool stays outside that comparison as long as no tool result, no tool-search result and no `tool_addition` has referred to it by name. The exemption covers only that unnamed period. `prefix_diff.py`, the script that compares consecutive captured requests, applies the same rule and skips deferred tools that haven't been named yet.